**Q: With no live CMMS connector, what stops a supervisor from mistaking last night's maintenance export for current tickets in the claude-for-manufacturing daily report?**

The freshness banner does. The plugin's downtime record contract keeps its shape when no connector to a CMMS, the maintenance ticket system, is live, and the one thing it requires to change is disclosure. Fields such as `maintenance_wo` and `cited_work_orders` are then filled from exported maintenance history, so the record is export-sourced. The freshness banner of the consuming skill, `daily-production-report`, must name it as export-sourced. The contract gives the purpose directly: "so nobody reads a nightly export as this morning's tickets."